**The Google Cloud identity is connected in Claude Tag. Will Claude just figure out which bucket to use?**

Connecting the identity gives Claude access, but Claude also needs to know what the identity is for. Add a line to the custom instructions of the scope where it will be used. For example:

```text
Use the Cloud Storage JSON API at storage.googleapis.com to read the bucket example-reports. Google Cloud access is already set up.
```

This line names the API, the host, and the resource, and tells Claude that access already exists. Replace `example-reports` with your own bucket. The host you mention should be among the connection's **Allowed hosts**, and Claude uses the identity only in channels where the connection's bundle applies.